**Q: What does the sandbox for testing claude-agent-sdk-python's `download_cli.py` look like?**

The repo's `verify` skill builds it in a `mktemp -d` directory, copies in the four build scripts, and writes a sample pinned version as `__cli_version__` in `src/claude_agent_sdk/_cli_version.py`:

```bash
SB=$(mktemp -d); mkdir -p $SB/stub $SB/home $SB/repo/src/claude_agent_sdk
cp scripts/{download_cli.py,build_wheel.py,update_cli_version.py,_cli_version_validation.py} $SB/repo/scripts/
printf '__cli_version__ = "2.1.208"\n' > $SB/repo/src/claude_agent_sdk/_cli_version.py
```

Once stub `curl` and `bash` executables are in `$SB/stub`, the script runs under `env -i` with four variables: an isolated `HOME`, a `PATH` that lists the stub directory first, `MARKER` (the file the stubs log to) and `CLAUDE_CLI_VERSION`.

```bash
cd $SB/repo
env -i HOME=$SB/home PATH=$SB/stub:/usr/bin:/bin MARKER=$SB/m \
    CLAUDE_CLI_VERSION=2.1.208 .venv/bin/python scripts/download_cli.py
```